An IT administrator prepares workstations for a game studio and wants every new Claude Code session to begin on one particular model. The programmers, though, should be free to switch, and the model they pick should still be there after they restart the tool.

The `ANTHROPIC_DEFAULT_MODEL` environment variable fits this case. Claude Code 2.1.236 (August 19, 2026) added it to set the model that new sessions start on. A pick made with the `/model` command still overrides it, and that pick persists across restarts. This is where it differs from `ANTHROPIC_MODEL`, which does not behave that way.

The administrator therefore sets `ANTHROPIC_DEFAULT_MODEL` in the workstation environment rather than `ANTHROPIC_MODEL`. A programmer who prefers something else opens `/model`, chooses once, and keeps that choice.